Running a Zoom Meeting SDK transcription bot in a container involves several groups of packages in the Zoom plugin's Linux guide (anthropics/knowledge-work-plugins). The build tools are `build-essential` and `cmake`. The X11/XCB libraries are `libx11-xcb1`, `libxcb-xfixes0`, `libxcb-shape0`, `libxcb-shm0`, `libxcb-randr0`, `libxcb-image0`, `libxcb-keysyms1` and `libxcb-xtest0`. Alongside them come `libglib2.0-dev` and `libcurl4-openssl-dev`, while audio is covered by `pulseaudio` and `pulseaudio-utils`. All of them are installed with `apt-get install -y` in the guide's Dockerfile, whose base image is `ubuntu:22.04`.

```dockerfile
FROM ubuntu:22.04
```